**The run-following loop in the Python SDK**

A run-following loop for Claude Managed Agents (beta) opens the stream before sending the task, tracks each dynamic workflow run from creation to end, and doesn't treat `workflow_run.error` as an end. It exits on an `end_turn` idle with no open run or on termination. Other idles leave it waiting, so `budget_reached` and `retries_exhausted` need client code.

```python
open_runs: set[str] = set()
with client.beta.sessions.events.stream(session.id) as stream:
    client.beta.sessions.events.send(
        session.id,
        events=[{"type": "user.message", "content": [{"type": "text", "text": task}]}],
    )
    for event in stream:
        match event.type:
            case "workflow_run.created":
                open_runs.add(event.workflow_run_id)
            case "workflow_run.status_ended":
                open_runs.discard(event.workflow_run_id)
            case "session.status_idle":
                if not open_runs and event.stop_reason.type == "end_turn":
                    break
            case "session.status_terminated":
                break
```